**Does kicking someone out of a workspace revoke every API key they touched?**

*My assumption was that on Claude Platform, removing a person from a workspace shuts off all keys connected to them. A coworker says it's more complicated.*

Your coworker is right: the outcome depends on the type of key.

- A **personal key** stops working in that workspace shortly after its user is removed from it, so expect a brief delay rather than an instant cutoff.
- A key in the **Claude Code workspace** is bound to the member who created it and stops working when that member is removed.
- A **workspace key**, which is a legacy key with no owner, continues to work after the person is gone.

Check which kinds of keys the workspace holds before you treat a removal as a full revocation.